A purchasing agent hears that a batch of bar stock may be behind a defect and checks the quality register to see whether the vendor has been implicated. The relevant field in the claude-for-manufacturing plugin's quality register record is `supplier_caused`, a boolean or null written by the `root-cause-capa` skill.

It is true only when the supplier-caused flag was raised, a separate handoff that `root-cause-capa` emits to `supplier-quote-request`. Until the matter has been investigated the field is null, so an empty value does not clear the supplier.

```yaml
supplier_caused: true
```

The register row holds just this marker. The supplier signal itself lives on the Supply Chain page, which is where the purchasing agent should look for it.